**Reading `period_to_date_spend`**

Treat `period_to_date_spend` as informational. In the Spend Limits API for Claude Enterprise, the field shows what a member has spent so far in the period, as a decimal string in minor units such as cents. The underlying reading can be temporarily unavailable. In that case the field contains `"0"` and the request doesn't fail with an error. Because of this, a `"0"` can't be taken as proof that the member has spent nothing.